**Questions and answers on the effects of `/corporate-legal:customize`**

These answers concern the profile-editing skill in the corporate-legal plugin of Anthropic's claude-for-legal repository.

**Which files does Claude consult?**
The skill directs Claude to start with the plugin config, `~/.claude/plugins/config/claude-for-legal/corporate-legal/CLAUDE.md`, and the shared profile one directory higher, `~/.claude/plugins/config/claude-for-legal/company-profile.md`.

**Can an edit reach beyond this plugin?**
Yes. The `company-profile.md` file is common to all 12 claude-for-legal plugins. Edits to company name, industry, jurisdictions, practice setting or stage are saved there, and Claude is told to say that all 12 plugins are affected.

**Does a new materiality threshold rewrite past findings?**
No. In the skill's example of moving the threshold from $250K to $500K, `/diligence-issue-extraction` and `/material-contract-schedule` adopt $500K as the cutoff from then on, but findings already logged remain as they are. Applying the new figure retroactively requires a re-run.

**What happens when trust in AI bulk review is raised?**
The skill's example changes the setting from "check every row" to "spot-check 10%". After that, `/ai-tool-handoff` performs QA on a 10% sample instead of on every extraction.

**What if a user wants the review and citation markers gone?**
Claude must first lay out the trade-off. The skill regards the `[verify]` tags on cited authorities, the source attribution tags on retrieved documents and the `[review]` flag as load-bearing guardrails.